A portfolio of litigation matters can be compared and rolled up when each matter was recorded the same way. The litigation-legal plugin in Anthropic's claude-for-legal repository gets there with three files: `_log.yaml`, whose uniform rows feed the status skill's rollup; `matter.md`, which carries narrative detail that a row has no room for; and `history.md`, which serves as the record of events. Applying one identical intake to every new matter, and starting these records, is the work of the `/matter-intake` skill.